Halfway through a mock job interview, a practice app on Claude Sonnet 5.6 moves from warm-up chat to the technical round. At that moment the developer wants to do two things: hand Claude fresh instructions and have it work harder. The plan is two system messages back to back.

The second goal is covered by per-message effort, a Claude API beta that needs the `mid-conversation-output-config-2026-07-01` header. Its system message has empty `content` and carries only the level:

```json
{"role": "system", "content": [], "output_config": {"effort": "high"}}
```

Putting it beside the instruction message adds a condition. When an effort message is adjacent to a `system` message that has content, the placement rules for mid-conversation system messages apply to both of them, not only to the one with text. The developer should check the pair's position against those rules.